**Refusal fallback middleware retry errors: C# and Ruby**

`BetaRefusalFallbackHandler` (C#) and `Anthropic::BetaRefusalFallbackMiddleware` (Ruby), the beta Claude SDK components that retry refused requests, move on to the next fallback list entry when a non-streaming retry returns an error. They end differently. C# raises the last entry's error, while Ruby gives you the refusal if the last entry fails. C# has an added step: after a 400 error, a retry that had a credit token and entry fields other than `model` is first sent once more without the token.